**Code review: a Python harness that compares Claude models and effort levels**

The submitted harness scores each model and effort pairing on the team's eval. `verify_cache` and `run_eval` are the team's own helpers.

```python
verify_cache(cells[0])
for cell in cells:          # each cell is a (model, effort) pair
    results.append(run_eval(cell))
```

**Blocking: the cache is verified once.** Prompt caching on the Claude API is per-model, so a pass on the first cell proves nothing about a cell that uses another model. Any change of model or effort can quietly break a cache that was working. The extra spend then shows up in the results as if the new setting were inherently more expensive. Move the check inside the loop:

```python
for cell in cells:
    verify_cache(cell)
    results.append(run_eval(cell))
```

**Blocking: `verify_cache` tests one condition of three.** It confirms that cache breakpoints are set on the request. It should also confirm that the cached prefix, the part of the prompt meant for reuse, holds no dynamic content. The third condition comes from the response, where `cache_read_input_tokens` must be nonzero:

```python
def cache_is_being_read(usage: dict) -> bool:
    return usage.get("cache_read_input_tokens", 0) > 0
```

**Requested: record the usage fields for every cell.** The team needs to know what those fields look like when the cache loop is healthy, or it will not recognize a drop in reads.

**Requested: stop on a failed check.** When reads fall, the next action is to find the specific thing that invalidated the cache. A cell's cost should not enter the comparison until that cause is identified. The same habit applies outside this harness: cache health gets re-verified after every change, not just at initial setup.